**The shared layer of Claude Commerce Agents**

Anthropic's GitHub repository anthropics/commerce-agents contains two agents built on Claude: a shopping agent that a business embeds in its app for customers, and a merchant agent that staff use to run the back office. Both rest on a package named `commerce-common`, imported as `commerce_common`, which holds the mechanisms the two roles share and gives each mechanism one module. The role packages, `shopping_agent` and `merchant_agent`, layer their own types, prompts, tool contracts and gates over it. The runtimes import the common package and the role packages together.

An agent's settings begin in `config.py`. Its `BaseAgentConfig` covers identity, models, budgets, capabilities, memory, caps and long sessions. The same file holds `append_only_history`, which picks the turn loop from the model.

Skills reach the prompt through `skills.py`, where `SkillRegistry` loads `SKILL.md` directories and renders the prompt index.

The layout of each request is settled in `prompt_assembly.py`. Cache breakpoints go in three places: the static system block, the tool array and the newest persisted message. Per-request context goes in a system message after the user's message each turn; on earlier models it goes in a second system block instead. The module also handles the clock for that context.

Memory is spread over two files. `memory.py` holds the `MemoryStore` contract, the write filter, `validate_fact`, extraction and `MemoryRuntime`. The data types `MemoryFact` and `MemoryCategory` are defined in `types.py`, next to `ClockContext`.